**Q: I've done plenty of enrichment work. Since Enrichr MCP Server covers every Enrichr library, I assume it hands back the full results and I apply my own significance cutoff afterwards?**

That assumption is mistaken about the results, though right about the coverage. According to its Claude marketplace listing, Enrichr MCP Server, the Model Context Protocol (MCP) server made by Tianqi Tang, supports all available gene set libraries from Enrichr. What it returns is narrower: only statistically significant results, defined as adjusted p < 0.05, for LLM tools to interpret. The threshold applies to the adjusted p-value, and a result that doesn't meet it is not part of what the server sends back.